Removing members from a Zoom contact group is a DELETE on `/contacts/groups/{groupId}/members`, the same path where GET lists members and POST adds them. A contact group is read, updated and deleted with GET, PATCH and DELETE on `/contacts/groups/{groupId}`, while GET and POST on `/contacts/groups` list and create. None of these paths start with `/groups`, which is a separate set of endpoints. The Zoom plugin in anthropics/knowledge-work-plugins places them under the Contact Groups tag of the Zoom Users API.